**`CommandHandler::SendToAllFromBackground()`**

`SendToAllFromBackground()` is the thread-safe send method of the `CommandHandler` class in the Zoom plugin's Linux example for the Zoom Video SDK command channel. It is meant for polling threads, HTTP handlers and any other non-main thread. Internally it calls `g_idle_add()`, which schedules the send on the GLib main thread. The sample polling thread fetches data, sends it this way when it is not empty, and sleeps 3 seconds on each pass.

```cpp
void pollingThread(CommandHandler* cmdHandler) {
    while (running) {
        std::string data = fetchDataFromServer();
        if (!data.empty()) {
            cmdHandler->SendToAllFromBackground(data);
        }
        std::this_thread::sleep_for(std::chrono::seconds(3));
    }
}
```